Higher runtime and token cost, a pending approval that no longer stops the whole agent, and new rules for how the client answers tool calls all trace back to one choice in Claude Managed Agents: creating the session with async tools. The benefit is an agent that stays active while calls are open. The extra cost is possible rather than certain, but the narrower approval is part of the design, since a call awaiting a decision pauses alone while the agent proceeds.